The cross-posted `agent.custom_tool_use` event tells your client that a subagent in Claude Managed Agents (beta) has called a custom tool. It shows up on the primary thread, the session-level event stream, and your client can act on the call right then. Waiting for `session.status_idle` adds delay: a session becomes `idle` only when no thread is `running`, which can be long after the subagent made its call.